If a Ctrl shortcut in Claude Code matches nothing while a Cyrillic layout is active, the terminal may be delivering the Cyrillic character, which corresponds to no binding. Where the terminal gives no key position, Claude Code goes by what it receives, so the Latin shortcut fires when an ASCII control code comes through. Position-based matching needs a terminal that uses the Kitty keyboard protocol and reports where the key sits on a US layout. There, pressing Ctrl with the physical W key under a Russian layout runs the `ctrl+w` binding.